**Credentials sent to the gateway in `inferenceFoundryBaseUrl`**

A gateway named in `inferenceFoundryBaseUrl` receives from Claude Desktop on 3P the same credential that Microsoft Foundry would receive. Depending on how the deployment authenticates, that is the API key, the output of the credential helper (an executable that prints the credential at runtime), or, with in-app sign-in, each user's Entra ID token. That token is issued for the Azure Cognitive Services audience, so a gateway that validates tokens must accept that audience.